**Questions and answers on the oncall memory in claude-tag-oncall**

*What is the oncall memory?*
It is the single record of how teams run oncall that every channel reuses under the claude-tag-oncall plugin, which adds oncall skills to Claude Tag (@Claude in Slack). Each team has its own section in it.

*Where is it stored?*
Claude Tag keeps notes and rereads them at the start of every conversation. There is one set of notes for each channel and one shared set for the whole workspace. Oncall setup saves into the shared set, which is why every channel starts from it, newly opened incident channels included.

*Which skill adds a team's section?*
The `oncall-init` skill does. It guides the person through setup, checks which tools Claude can reach, learns how that team's oncall works, and adds the team's section.

*How often is setup run, and where?*
It is run once in each team's monitoring channel, the standing Slack channel where that team's alerts land.

*Can a second team's setup erase the first team's section?*
No. Each run appends the part for its own team and never overwrites another team's.

*What other skills does the plugin contain?*
There are six in all. Besides `oncall-init`, the plugin has `incident-init` for incident setup, `incident-investigate` for investigation, `incident-sitrep` for status updates, `incident-postmortem` for postmortems, and `oncall-handoff` for the rotation handoff. Alerts monitoring and ticket triage are not separate skills; both are parts of `incident-investigate`.